The practice profile of the Employment Counsel Plugin (`employment-legal`), part of Anthropic's claude-for-legal repository, is the configuration file for the plugin's in-house employment law workflows. It is stored at this path:

```
~/.claude/plugins/config/claude-for-legal/employment-legal/CLAUDE.md
```

According to the plugin's README, the profile "isn't static". It improves as the plugin is used, and the file survives plugin updates.